While testing a chemistry tutoring app, Dmitri opened the panel that displays Claude's reasoning and found a block of scrambled characters instead of sentences. He tried decoding it, got nothing, and planned to filter such blocks out of the saved chat.

What he saw is a `redacted_thinking` block. The Claude Messages API returns one, as part of extended thinking, when portions of the model's thinking were safety-redacted. Its `data` field is opaque and encrypted, with no readable content, so decoding it gains nothing.

His display can skip the block, but his history cannot: `redacted_thinking` blocks must be passed back to the API unchanged when continuing a multi-turn conversation. In Python, on the parsed JSON response:

```python
for block in response["content"]:
    if block["type"] == "thinking":
        print(block["thinking"])
messages.append({"role": "assistant", "content": response["content"]})
```